**Sequence of a dedupe run in the anthropics/claude-code repository**

The command file `.claude/commands/dedupe.md`, in the GitHub repository for Claude Code, sets out five steps for finding duplicates of a GitHub issue and tells Claude to follow them precisely. The first four steps hand work to agents that Claude launches.

**Step 1: eligibility.** An agent checks three things: whether the issue is closed, whether it does not need to be deduped, and whether it already has a duplicates comment that Claude made earlier. Broad product feedback without a specific solution and positive feedback are the file's examples of issues that need no deduping. When any of the three conditions holds, the instruction is not to proceed.

**Step 2: summary.** An agent views the issue and is asked to return a summary of it.

**Step 3: search.** Claude launches 5 agents in parallel. Working from the summary, they search GitHub for duplicates with diverse keywords and search approaches.

**Step 4: filtering.** The earlier results are fed into another agent, whose job is to remove false positives. A false positive here is an issue that is likely not actually a duplicate of the original. If this leaves no duplicates, Claude is again told not to proceed.

**Step 5: posting.** Claude uses the repository's comment script to post the duplicates that remain, passing them after the `--potential-duplicates` flag:

```
./scripts/comment-on-duplicates.sh --potential-duplicates <dup1> <dup2> <dup3>
```

A run reaches this step only if the issue passed the eligibility check and at least one candidate survived the filter.